**Organization plugins left in the `user` tier**

The README of Claude Code's sec-default mod describes when the engine leaves an organization's own plugin in the `user` tier, alongside the plugins a person installs. A copy from a remote marketplace (git, GitHub, npm) is there in a session where it does not prove against its install record and no list names it, or where managed settings don't declare that marketplace. A plugin that a version list turns on is there too. Such a plugin runs among a person's plugins in the chain, not ahead of them, and keeps its tools only through the `enabledPlugins` id exemption at `tool.register`.